# Overheard at the whiteboard: "Why not just drop the leftover calls?"

Two engineers are pairing on an agent that uses the beta browser toolset in the Anthropic Python SDK, with their own loop in place of the SDK's tool runner. Their driver, the object that operates the browser, is called `browser`.

**Ines:** Claude asked for `navigate`, `left_click` and `screenshot` in one turn, and the click failed. Can I still take the screenshot?

**Ravi:** No. Batch actions in the browser use tool require a stop at the first failure, and with no tool runner that's on our code.

**Ines:** So the screenshot call disappears from the conversation.

**Ravi:** It doesn't run, but it still gets a reply.

**Ines:** From `browser.tool_result(call)`?

**Ravi:** Not that one. A skipped call stays away from `tool_result`, and in TypeScript from `toolResult`. We write the block ourselves and `continue`:

```python
results.append(
    {
        "type": "tool_result",
        "tool_use_id": call.id,
        "toolset_name": call.toolset_name,
        "content": "Not executed: an earlier action in this turn failed.",
        "is_error": True,
    }
)
continue
```

**Ines:** I'd prefer something shorter, like "Skipped."

**Ravi:** The wording is fixed by the browser use tool, so that sentence goes in exactly. The reply has three required ingredients: that text, `is_error` set to true, and the `toolset_name` of the call we skipped.

**Ines:** And `tool_use_id`?

**Ravi:** It comes from `call.id`. With `type`, that makes five fields in the block.

**Ines:** If we adopt the tool runner next quarter, will those replies change?

**Ravi:** They won't. For calls left over after a failure, the runner sends the same error result, with the same `toolset_name` and the same sentence.